**`MCP_INSPECTOR_API_TOKEN` and `DANGEROUSLY_OMIT_AUTH`**

`MCP_INSPECTOR_API_TOKEN` is an environment variable that pins the MCP Inspector web backend to a known session token, the credential that guards its `/api/*` routes. Pinning helps with scripted launches. `DANGEROUSLY_OMIT_AUTH=true` goes further and switches the token check off entirely. Since the backend can spawn processes on the machine, that setting belongs only on a machine where nothing else can reach the port.